**Running Claude Code cloud sessions inside your own network**

An organization on a Team or Enterprise plan that wants Claude Code cloud sessions to execute on machines in its own network deploys runners there. Those runners carry out whatever code the model directs, for any person able to dispatch a session to them, so locking them down comes first and linking them to production systems comes second. The feature that provides this setup is the Claude Code self-hosted environment, currently a public beta.